**Q: Does the PaidSync GA4 plugin ship with a connector? Which host?**

Yes. Google Analytics Skills by PaidSync.ai, a Claude marketplace plugin for Google Analytics 4 (GA4), bundles one connector. It appears in the plugin's list of included items under the name Paidsync, and it connects to `mcp.paidsync.ai`. This connector is what the plugin's skills use when they work live. The alternative is to give the skills your GA4 exports. Alongside the Paidsync connector, the plugin includes six GA4 skills, such as `ga4-property-audit` and `ga4-tracking-fix`.